**`tool_use_id` on a streamed code execution result**

`tool_use_id` links a code execution result to the call that produced it: its value equals the `id` of the earlier `server_tool_use` block. In a Claude API stream (`"stream": true`), the field arrives together with everything else in the result block, since results are never split into deltas. A single `content_block_start` event carries the complete block:

```json
{"type": "bash_code_execution_tool_result", "tool_use_id": "srvtoolu_xyz789", "content": {"type": "bash_code_execution_result", "stdout": "...", "stderr": "", "return_code": 0, "content": []}}
```